**Questions and answers: what early 2025 brought to the Anthropic Python SDK**

*Which release first supported thinking?*
Version 0.47.0 (2025-02-24) added support for thinking together with Claude 3.7. On the client side, it added more status exceptions and allowed `NotGiven` to be passed for the request body.

*Did the Claude 4 models arrive with Claude 3.7?*
No. They came three months later, in version 0.52.0 (2025-05-22). That release also added the Files API, the code execution tool and the MCP connector.

*Was web search part of 0.52.0?*
It shipped one release earlier. Version 0.51.0 (2025-05-07) added web search capabilities for the Claude API. A project held at 0.51.0 therefore has web search support but predates the Files API, the code execution tool and the MCP connector.

*When did citations appear?*
Citations were added in version 0.45.0 (2025-01-23), about a month before thinking.

*How did streaming code get access to a request ID?*
Version 0.44.0 (2025-01-21) added a `request_id` getter for streaming. It followed two 2024 changes: version 0.31.0 (2024-07-10) made the request-id header more accessible, and version 0.40.0 (2024-11-28) added the `._request_id` property to object responses. The names differ, since the property on object responses begins with an underscore and the streaming getter does not.

*In what order did these features land?*
The streaming `request_id` getter came first (0.44.0), followed by citations (0.45.0), Claude 3.7 and thinking (0.47.0), web search (0.51.0) and the Claude 4 models (0.52.0).